# Workload Identity Federation in MCP tunnels

MCP tunnels, a research preview on Claude Platform, carry traffic to MCP servers in a private network by way of a tunnel stack that the customer runs there. The recommended way for that stack to authenticate to the Tunnels API is called programmatic access, and it rests on Workload Identity Federation, through which the stack obtains short-lived API tokens from the customer's own identity provider.

Three pieces must be in place. The first is an OIDC issuer registered for the provider whose tokens the stack presents; GitHub Actions, Google Cloud, AWS IAM and a Kubernetes cluster are examples. The second is a federation rule whose scope is `workspace:manage_tunnels`. The third is membership: the service account tied to that rule has to be added to the workspace that holds the tunnel.

Permissions in the Claude Console come in layers. An organization admin creates and archives tunnels, rotates the tunnel token and manages certificates, whereas the developer role is limited to viewing the **MCP tunnels** page and tunnel details. Programmatic access carries a further condition. Its toggle, **Set up programmatic access**, is displayed during creation only if the person's role can manage federation rules, and it starts switched off. Otherwise a notice takes its place, the stack follows the manual flow, and the remaining creation steps do not differ.

Federation is therefore optional. Leaving it out is fully supported, and whether you deploy with Helm or with Docker Compose, the deploy guide has a **Without programmatic access** tab for that path.